**Decision guide: which credentials does List Review Cases take?**

The beta List Review Cases endpoint (`GET /v1/compliance/review/cases`) lists the review cases that Anthropic has sent about flagged messages. How a curl request proves its identity depends on the platform through which you reach Claude.

**You call the Claude API directly at `api.anthropic.com`.** Send an Anthropic key as a bearer token. An Admin API key can call the endpoint when it has the `read:compliance_review_cases` scope.

```bash
curl https://api.anthropic.com/v1/compliance/review/cases \
    -H 'anthropic-version: 2026-10-21' \
    -H "Authorization: Bearer $ANTHROPIC_API_KEY"
```

**You use Claude Platform on AWS.** Drop the bearer API key and sign the request with AWS SigV4 (AWS's request-signing method), using your AWS access key ID, secret access key and session token. Anthropic's AWS example also identifies the workspace in an `anthropic-workspace-id` header. These are the curl options involved:

```bash
    --aws-sigv4 "aws:amz:$AWS_REGION:aws-external-anthropic" \
    --user "$AWS_ACCESS_KEY_ID:$AWS_SECRET_ACCESS_KEY" \
    -H "x-amz-security-token: $AWS_SESSION_TOKEN" \
    -H "anthropic-workspace-id: $ANTHROPIC_AWS_WORKSPACE_ID"
```

**You use Google Cloud (Anthropic managed).** Keep the `Authorization: Bearer` header, but fill it with a Google access token from the `gcloud` command-line tool:

```bash
    -H "Authorization: Bearer $(gcloud auth application-default print-access-token)"
```

Two contrasts help to keep the three apart. The direct API and Google Cloud both use a bearer header, yet the tokens differ: one is an Anthropic API key and the other comes from Google. AWS is the only one of the three whose example call signs the request, and the only one whose example sends `anthropic-workspace-id`. The AWS and Google Cloud options above go with those platforms' own hostnames, not with `api.anthropic.com`.